The security policy of the GitHub repository anthropics/claude-code-playground, kept in the file SECURITY.md, says that Anthropic's security program is managed on HackerOne. It asks that any validated vulnerability be reported through the HackerOne submission form rather than in a public issue. The form it links to is at https://hackerone.com/4f1f16ba-10d3-4d09-9ecc-c721aad90f24/embedded_submissions/new.